A sticky note on an ad-copy startup developer's monitor holds one Google Cloud project identifier. Linking a bucket to Anthropic will require two.

In the Claude Console's **Connect storage** dialog for customer-owned storage (Enterprise Frontier Safeguards, EFS, in beta), the project's *number* comes first. Enter it with a new bucket name and a region, which stays `us-east5` unless you pick another. Check all three before clicking **Continue**: afterward, changing them requires deleting the storage destination, Anthropic's record of the bucket, and connecting again.

The project's *ID* comes next. Select **Terraform**, type the ID, and download `customer-bucket-setup-gcs.tf` into an empty folder. From that folder, run the two `terraform` commands that the dialog displays with your own values filled in.